When Anthropic has verified the identity of a developer, that is the condition behind the "Verified" developer tier shown on plugins in the Claude marketplace. One plugin carrying this tier is a tool for querying employees, shifts and other workforce management data from an LLM. It is made by Celayix and listed under the name Celayix.